A `503` that repeats on each attempt to add to a Claude Tag Bundle, while remove-only requests succeed, can come from where the organization keeps its data. The Claude Tag API, a beta limited to Claude Enterprise organizations, gives this response every time to organizations that store their data outside the US. A retry loop around the adding request will keep seeing the same status.